A Linked billing connection, the tie between a customer's Claude organization and the user profile that represents the customer in the developer's organization, usually ends in one of three ways. The customer unlinks the app, an Admin of the developer's organization unlinks the customer in the Claude Console, or the developer's back end ends the connection through the API. Anthropic sends the developer no notice when a customer unlinks, so the developer checks whether customers are still linked. Linked billing is in beta.